**Decision guide: does this instruction belong in the MCP server or in the skill?**

Builders of Claude agents have two places to write instructions. Model Context Protocol (MCP) links Claude to third-party tools, and skills teach Claude to use those tools well. Anthropic says the combination yields agents that follow a team's workflows in place of generic processes needing constant correction. The questions below apply Anthropic's December 2025 guidance on where each instruction should go.

**Does the instruction explain how to use the server and its tools correctly?** It belongs in the MCP server. Servers may include tool usage hints and prompts for common tasks, which keeps knowledge about a tool close to that tool. Keep these instructions generic by design. In Anthropic's example, a Salesforce MCP server might specify query syntax and API formats.

**Does it explain how to use the tools for a given process, or in a workflow spanning several servers?** It belongs in a skill. Continuing the Salesforce case, a skill would specify which records to check first, how to cross-reference them against Slack conversations for recent context, and how to structure the output for the team's pipeline review.

**Does it concern presentation, sequencing or workflow logic?** Anthropic assigns all three to skills and leaves connectivity to MCP.

**Do the server and the skill both address the same point?** Check them for conflict. Anthropic warns that if the MCP server says to return JSON while the skill says to format as markdown tables, Claude has to guess which one is right.